Setting up a client-side throttle for an agent backend means choosing targets that keep traffic within bounds. Calls that make something new should stay within 300 per minute, and calls that retrieve, list or stream should stay within 1,200 per minute. Those values are the per-organization create and read endpoint limits of Claude Managed Agents (beta). A throttle tuned to them still has to leave room for two further organization-level controls, namely spend limits and usage-tier rate limits.